A founder looking for the v1/v2 plan after a build with Anthropic's launch-your-agent skill will find it in NEXT-DIRECTIONS.md. Alongside that file sit an overview page, an eval scaffold, a launch script that is resumable, the exact API payloads and the build sheet for the agent on Claude Managed Agents. The skill gathers all of these in one folder called `my-agent/`.